A platform architect has two kinds of request on his desk. Office staff want an assistant for everyday writing and research, while developers want AI steps inside automated jobs that nobody watches step by step. Buying a seat for each automated job looks wasteful.

Jamf split its architecture by design along this line, Anthropic's case study reports. Claude Enterprise handles broad employee knowledge work through a governed interface. Claude on Amazon Bedrock handles developer-controlled API access for embedded workflows that don't need a human at every step; Amazon Bedrock is a platform for building generative AI applications and agents at production scale. Cost was part of the logic as well. Usage-based pricing suited Jamf's engineering-driven workloads, where per-seat licenses don't make economic sense.